**I like keeping little data classes tucked inside the service class that uses them. Is that okay for the class I give Claude's Java SDK as an output schema?**

Nesting is fine as long as the nested class is marked `static`. For structured outputs, where Claude answers in JSON that follows a schema, the Java SDK derives the schema from the class passed to the request builder's `outputConfig()` method. Such schema classes need to be declared in one of two ways: as top-level classes, or as `static` nested classes.

```java
class LeadService {
    static class ContactInfo {
        public String name;
        public String email;
    }
}
```

Here `ContactInfo` qualifies and can go into `.outputConfig(ContactInfo.class)`. If your nested class lacks the modifier, add `static` or move the class to the top level.